**Projects for recurring research in Claude Cowork**

A project in Claude Cowork can be created from a study folder, the folder on your machine that holds a study's transcripts, discussion guide and participant roster. Doing so keeps three things attached: your discussion guide, your taxonomy and memory. This step is recommended for researchers who run studies regularly, and it builds on a folder that Claude has been given access to in the Claude desktop app.